**Q: How many flat rounds before I stop adding instructions for a stubborn feature of my Claude app and suspect something else?**

A: Three. In eval hill-climbing, the cycle of changing a Claude-powered app and re-running a fixed eval, a feature whose score has not moved in three rounds has hit a wall. Piling on more content at that point without a diagnosis is a known failure mode. First ask where the failure comes from. It may be the grader that scores the outputs, the harness that runs the eval, or a structural limit. Settle that question before writing any further content for the feature.